Grant applications reach a small arts foundation as Word narratives and Excel budgets, and some narratives embed photos of past exhibitions. The developer of its review tool hoped to attach them all the way PDFs are attached.

The `document` block of the Claude Messages API doesn't support .docx or .xlsx. For those formats, convert the file to plain text and place that text directly in the message. This covers the budgets and the text-only narratives.

Narratives with photos take a different path. A .docx file containing images should be converted to PDF first and sent through Claude's PDF support, which has built-in image parsing and allows citations from the PDF. If a spreadsheet needs analysis as a dataset, upload it for the code execution tool with a `container_upload` block.